**Q: I'm fairly new to the Anthropic Terraform provider, and I only want the memory stores that were made during a certain window of time. Can I narrow the list by date?**

You can, with two optional String arguments on the `anthropic_beta_bedrock_memory_stores` data source. `created_at_gte` returns only memory stores created at or after the time you give, and that bound is inclusive. `created_at_lte` returns only memory stores created at or before the time you give. The first marks the start of your window and the second marks the end:

```hcl
variable "window_start" {
  type = string
}

variable "window_end" {
  type = string
}

data "anthropic_beta_bedrock_memory_stores" "window" {
  created_at_gte = var.window_start
  created_at_lte = var.window_end
}
```

Both arguments filter on creation time. Each is optional, so you can set just one for an open-ended range.